A travel booking agent sends Claude a dozen tool definitions, a system prompt about fare policies, and the running chat. Its developer has marked one message block with `cache_control` so that repeated input gets reused, and she assumes only that single block is covered, leaving the bulky tool definitions out.

Prompt caching in the Claude Messages API covers more than the marked block. It applies to the full prefix, the opening stretch of the prompt, which is made of `tools`, then `system`, then `messages`, in that order. Coverage extends up to and including the block designated with `cache_control`. In her request, the tool definitions come first and the fare policy system prompt comes second, so both fall inside the cached prefix, along with the messages through the marked block. Content after that block lies outside it.